**Shared HTTP settings for a Claude Enterprise reporting tool**

An internal tool might pull data from the Claude Enterprise Analytics API, query the Compliance API, and call the Claude Enterprise endpoints of the Admin API for user management and spend limits. One header belongs on all of those requests, just as it does in the rest of the Claude API, and that header is `anthropic-version`. The guides for these endpoints began showing it on September 1, 2026, so code copied from earlier examples is worth checking for it.